Following a friend's notes, an Owner at a catering company hunts for an "Add" menu with separate choices for uploading skills and plugins. Her Claude **Organization settings** has none of that. It shows a **Library** group with separate pages, one of them named **Plugins**.

In this layout, on Team and Enterprise plans, she selects **Add plugins** on the **Plugins** page and chooses from:

* **Upload a file**: a plugin zip or a skill file
* **Create a plugin**: a plugin written in the browser
* **Sync from GitHub** or **Sync from GitLab**: a plugin marketplace repository that contains the organization's plugins
* **Browse Anthropic sources**: one of Anthropic's catalogs

Her menu-costing skill file and her event-planning zip both go through **Upload a file**. To add another marketplace in this layout, she uses **Add marketplace** on the **Marketplaces** page.